# F6 in Claude Docs

F6 in Claude Docs, or Cmd+F6 (Ctrl+F6 on Windows), moves focus out of the text to a control that depends on context. When text is selected, it goes to the formatting toolbar. When the cursor is in a table or code block, it goes to that block's "More actions" button. Escape or Tab returns to the text. Unlike in Claude Slides and Claude Design, F6 doesn't work with Shift in a doc.